Forty turns into a session, a data-cleaning agent that Marek built for a museum's catalog is paying full input price for most of its growing conversation. He marked only the opening instructions for reuse, back on the first turn, and never touched that marker again.

The marker is a cache breakpoint. The Claude API writes context up to the breakpoint to the cache and checks whether it matches prior entries, so a breakpoint left at the start covers none of the later turns. For multi-turn applications such as agents, Anthropic recommends moving the breakpoint to the latest message in order to keep the cache up to date. Its April 2, 2026 article on agent harness design calls this principle "Update breakpoints" and says to use auto-caching for it. Marek's fix is to use auto-caching so the breakpoint follows the newest message.